**Our logger shares a preview-enabled Claude Managed Agents connection with the UI. Must it process the delta events to end up with the full conversation?**

It can drop them. `event_start` and `event_delta` are preview events from the beta event deltas feature, and they exist so that a display can show text early. The buffered events are the record: each `agent.message` is emitted after its model request completes and is always authoritative. A client that ignores previews still receives a complete, correct stream.

In Python, the logger can filter them out at the top of its loop:

```python
for event in stream:
    if event.type in ("event_start", "event_delta"):
        continue
    print(event.type)
```

Previews are best-effort, so logging the buffered events is also the dependable choice for a transcript.